**Q: I'm new to this. Before I message a group of customers using Attentive through Claude, can I find out how big that group is?**

Yes. In Attentive these groups are called audience segments, and checking segment sizes before you send is one of the features on the plugin's Claude marketplace listing. The Attentive MCP server, which connects your Attentive account to Claude and other AI assistants, also lets you create segments and update existing ones. Segments are built from your account's subscriber and product attributes. A typical order of work would be to describe the audience in plain language, have the segment created or updated from those attributes, and check its size before the send. Available features depend on your Attentive account and its enabled capabilities.